**Minimum values file for the Claude Managed Agents `cma-sandboxes` Helm chart? My install fails.**

The chart for Claude Managed Agents (beta) fails to install without three settings. Save them as `cma-values.yaml`:

```yaml
platform: gke
egress:
  clusterCIDRs:
    - 203.0.113.10/32
  cmaServer:
    public: true
```

`platform` takes `gke`, `eks`, or `generic` for any other cluster. `egress.clusterCIDRs` lists your other addresses that sandboxes must not reach, beyond the private ranges that the chart already blocks. The example address stands for your cluster's Kubernetes API endpoint. `egress.cmaServer.public: true` states that the Claude API has a public address.

In some cases `egress.clusterIsPrivate: true` takes the place of `egress.clusterCIDRs`, and the install guide in `anthropics/anthropic-cli` on GitHub says when. Depending on its DNS setup, a GKE cluster may also need a `gke` setting.